A project lead at a pathology lab is writing a short internal note on what Claude can call once it is connected to the lab's imaging platform. She has covered images, folders and annotations, and now needs the tools for analysis results plus a few that fit none of her headings.

For the Concentriq LS plugin for Claude, two tools concern analyses:

```
get_ias_analysis
list_ias_analyses
```

Reading AI analysis results is one of the abilities that the plugin's Claude marketplace listing names. Three further tools belong in her note:

```
get_search_status
get_user_guide_url
get_user_notification_settings
```

Their names refer to the status of a search, the URL of a user guide and a user's notification settings. All five appear in the tool list of the Concentriq LS plugin's listing on claude.com.